**`could not be verified as the daemon, so it was not signalled`**

`could not be verified as the daemon, so it was not signalled` is a message that `claude daemon stop` can print on any platform. It means the old process wasn't stopped. Find out which program has the process ID in question. If it is your own Claude Code supervisor, the process that runs background sessions for agent view (research preview), stop it. Leave any other program alone. Then delete `~/.claude/daemon.lock` and run `claude agents`.